A solo developer finishes the approval flow for a board-game rules explainer, so that cafés can pay for their own Claude usage. The redirect returns a code, but trading it for tokens fails with `the client is not registered for this grant`.

This is the `unauthorized_client` error from the code exchange in linked billing (Claude Platform OAuth, beta). It points at the app's setup in the Claude Console, and that particular `error_description` means the app has no operator service account, the account the app authenticates as when it bills customers. Choosing one fixes it.

If `error_description` names a workspace problem instead, there are two things to check. The app needs a default workspace that isn't archived, and the operator service account must be a member of it. The built-in workspace named **Default** is one such choice. No connection is made while the error stands.